# Setting the API key and address in Rust code

A desktop note-taking app written in Rust reads its settings from its own config file, including the Claude API key. The developer's workaround is to copy the key into the process environment at startup just so that `Client::from_env()` can be used.

The Anthropic Rust SDK (beta) offers a direct route. `ClientBuilder::from_env()` returns a builder for configuring the client in code. Chain the settings onto it and finish with `build()`:

```rust
let client = ClientBuilder::from_env()
    .api_key("my-anthropic-api-key")
    .build()?;
```

In the app, the string passed to `api_key()` is the value loaded from the config file. The same builder handles a different destination. If the team later routes traffic through a gateway, adding `.base_url("https://gateway.example.com")` to the chain before `build()` points the client at that address.